**Q: I'm new at the firm and was asked to turn on the Schwab Advisor Services connector for Claude. I assume I just click "Add to Claude" and we're done?**

No, the firm also has to go through an activation process with Schwab. The marketplace listing does show an "Add to Claude" button, but it directs firms to contact Schwab at 1-800-647-5465 (option 4) to begin activation. Approval is a further requirement: a firm principal must approve the firm's activation of the Schwab Advisor Services connector. The connector is meant for advisors who custody with Schwab Advisor Services and is for professional use only.